**`tool_result` blocks complete the loop**

`tool_result` is the block type that returns a custom tool's output to Claude in the Messages API. A custom tool is one that you define yourself in the request's `tools` parameter. When Claude calls it, the response contains a `tool_use` block. You then place the outcome in a `tool_result` block and send it in the next request. Custom tools in the Messages API are available on every Claude model.